Customers of a flower delivery service are getting two bouquets. The ordering tool places the order, then calls a courier service, and when that call is rejected the tool server passes a `401` back to the agent.

The agent runs in a self-hosted Claude Managed Agents deployment that gets its access tokens through workload authorization grants. An MCP server in this setup answers `401` to a missing or invalid token and `403` to a missing scope. Those answers belong before any tool runs.

After a tool has started, the server reports any failure as a tool error instead. Otherwise the deployment can send the request again, and the tool runs twice, which matches the duplicate orders. The florist's developer should check the token first, then catch the courier failure inside the tool and return it as a tool error.